KoalaFix's hosted server, according to the connector's listing in the Claude marketplace, receives only what Claude sends in a tool call. The same listing says the server refuses notes that look like secrets or keys. KoalaFix is a shared memory for software teams that use more than one AI tool, and the team's assistants connect to this server over MCP.